**The Asana Connector for Claude**

The Claude marketplace on claude.com carries a listing titled Asana, summarized in one line: "Connect to Asana to coordinate tasks, projects, and goals." The product it describes is a connector, a link that lets a person reach Asana from inside Claude. The listing page offers an "Add to Claude" link.

What the connector opens up is Asana's Work Graph, accessed directly from Claude. The listing attaches four actions to that access: search, create, update, and track. It applies those actions to three kinds of object, namely tasks, projects, and goals.

The listing also makes claims about how the connector fits into a team's work. It says that users can coordinate work across teams while connecting AI insights to real deliverables. It describes the connector as a complement to an Asana workspace, with 30+ tools for work management that sit alongside the workflows a team already has.

Beneath the description is a list of named tools. Three of them share the ending "_preview":

- `create_project_preview`
- `create_task_preview`
- `search_tasks_preview`

Two of these begin with "create" and one with "search", which match two of the four actions in the description. Their names refer to a project in one case and to a task or tasks in the other two.